**Chat framework quickstarts for Claude Managed Agents**

The `anthropics/claude-quickstarts` GitHub repository contains three complete, runnable applications from Anthropic that pair Claude Managed Agents (beta) with a popular chat framework:

- `managed-agents/chat-sdk` uses Vercel's Chat SDK for a research analyst.
- `managed-agents/assistant-ui` uses assistant-ui for a spreadsheet analyst.
- `managed-agents/copilot-kit-ag-ui` uses CopilotKit (AG-UI) for a personal finance assistant.

Each one combines a chat surface rendered by the framework with a managed session, a running agent instance that works server-side.